To find out which message started a synthetic turn, a host using the Claude Agent SDK for TypeScript can look at that turn's first reply or its result. Release 0.3.265 began naming the originating message in both places. The condition is that the message was marked synthetic with `isSynthetic: true` and was also given a `uuid`. The identifiers arrive in two fields, the singular `user_message_uuid` and the plural `user_message_uuids`.